**The reference Compose deployment: five protections**

The reference Docker Compose deployment of MCP tunnels on Claude Platform (research preview) hardens the tunnel stack containers in five ways. Images are pinned by SHA-256 digest, and four keys cover the rest:

```yaml
user: "65532:65532"
read_only: true
security_opt:
  - no-new-privileges:true
cap_drop:
  - ALL
```

In order, these give a non-root user, a read-only filesystem, disabled privilege escalation and no Linux capabilities. The file is one reference approach, and the operator is responsible for adapting it to the organization's security requirements.